An attorney at a software company has five interview accounts covering three separate allegations against a sales director. Two witnesses flatly disagree about what was said at a team dinner, and he is unsure how to lay it all out.

The internal-investigation skill in the employment-legal plugin of Anthropic's claude-for-legal repository organizes a memo's Factual Findings by issue, with one section per allegation. The findings are not arranged by witness and not purely chronologically, so his memo gets three sections with headings in this form:

```markdown
### Issue 1: [Allegation]
```

Each section narrates what the evidence shows. The skill tells Claude to cite investigation log entry IDs inline in brackets and to quote documentary evidence where significant. For the dinner, its instruction is to present the conflict directly: "do not smooth it over."